**I run a VPS on Hostinger. What can Claude actually do with it through the Hostinger Connector plugin?**

With the Hostinger Connector plugin, Claude can control three things on a Hostinger VPS: firewalls, snapshots and monitoring. VPS is one of the Hostinger service areas that the plugin covers, and you operate the server directly from Claude Code. No special command is needed, because you describe the request and Claude picks the right tool. The plugin's Claude marketplace listing gives "show VPS metrics for the last 24 hours" as an example prompt. The plugin connects Claude to Hostinger's remote MCP server, so nothing is installed on your own machine.